**No client library, please. What's the raw request for Voyage AI embeddings with an Atlas key?**

Send JSON to the Atlas Embedding and Reranking API at `https://ai.mongodb.com/v1/embeddings`. Include two headers: `Content-Type: application/json`, and `Authorization` carrying your MongoDB Atlas model API key as a bearer token. With the key stored in `VOYAGE_API_KEY`, the cURL call is:

```bash
curl https://ai.mongodb.com/v1/embeddings \
  -H "Content-Type: application/json" \
  -H "Authorization: Bearer $VOYAGE_API_KEY" \
  -d '{
    "input": ["Sample text 1", "Sample text 2"],
    "model": "voyage-4",
    "input_type": "document"
  }'
```

In the body, `input` lists the texts, `model` picks the Voyage AI model, and `input_type` marks the texts as documents here. A key scoped to a geography uses that geography's endpoint instead of `ai.mongodb.com`.